**Setting up AWS sign-in for Claude Desktop on 3P with Claude Platform on AWS. The SSO region has to match the workspace region, right? And what else do I enter?**

They don't have to match. **AWS SSO region** is the region where IAM Identity Center is turned on, and it can differ from **Workspace region**. AWS sign-in needs four SSO fields:

- **AWS SSO start URL** (`inferenceBedrockSsoStartUrl`) is your AWS access portal's address, such as `https://d-xxxxxxxxxx.awsapps.com/start`.
- **AWS SSO region** (`inferenceBedrockSsoRegion`) is the IAM Identity Center region.
- **AWS SSO account ID** (`inferenceBedrockSsoAccountId`) is the AWS account's 12-digit ID.
- **AWS SSO role name** (`inferenceBedrockSsoRoleName`) is the permission set's name, such as `ClaudeInference`.

You also fill in **Workspace region** and **Workspace ID**, and add at least one model under **Models**.